**Message edits that break preserved thinking**

Preserved thinking, the Claude API's match between a `thinking` block and the conversation before it, is broken by these changes to message history:

- truncation
- client-side compaction
- a per-turn reminder injected and then stripped
- old tool results trimmed later
- media dropped by a size cap
- a lossy round trip through the app's own message types

Each one rewrites earlier turns between requests. On models with the feature, such as Opus 5.5 and Claude Mythos 5.1, the result is lost reasoning after the edit point or a failed request.